A baker wants a particular stand mixer before the weekend, and the store has none to supply right now. A similar mixer from the catalog is in stock. The store's support lead wants to know how the assistant should present the two.

In Anthropic's `anthropics/commerce-agents` repository, the shopping agent's `search-discovery` skill covers searches that come back empty or sold out, and it gives two instructions for this case. An item the store cannot supply right now is shown as unavailable. Whatever the agent offers in its place is introduced as a stand-in, that is, a substitute for the thing the customer wanted. The baker would see her mixer marked unavailable, and the in-stock model would be described as a replacement for it, not presented as the item she asked for.